A physiotherapist has finished an app for home exercises. It works well, almost nobody downloads it, and he wonders whether other first-time builders hit the same wall.

Kostiantyn Vlasenko, who built the stress management app Respiro with Claude Code, described this gap in the Claude Code Day Zero Questionnaire™, a set of recurring questions for founders, in his profile dated May 1, 2026. Asked what he would have done differently, he said: "I wish I had realized earlier that building a product is actually the easy part. Communicating its value is much harder!"

His reasoning was that it is surprisingly easy today to build something high-quality, especially with tools like Claude. In Vlasenko's view, the real challenge is getting people to understand why the product matters and why they should care about it.